Choosing a model for a long-running chat on the Claude API includes checking whether it supports automatic server-side summarization of older context. In the Opus and Sonnet families, support starts at version 4.6 and covers later versions. For Fable and Mythos, versions 5, 5.1 and 5.2 qualify. These are the models on which the beta feature named compaction is offered.